**Up to 30 days of remote sign-in, on some plans**

Up to 30 days is how long Claude Code can stay signed in on a remote machine for certain plans and organizations, when Claude Desktop runs it there over SSH with a Claude account. An eligible user receives it at their next sign-in to Desktop, provided an SSH connection is saved at that time. Since Claude Desktop doesn't show whether you have this longer sign-in, prepare an unattended task so that Desktop can renew the sign-in before or during the run.